The brief for a ski resort's trail-conditions bulletin says only "use Claude through Google Cloud." The contractor writing the PHP side needs one more detail from the resort before choosing a class: is the offering run by Google or by Anthropic?

That question decides the client, because the Anthropic PHP SDK supports two Google Cloud offerings. Claude Models on Google Cloud (Google managed) is reached with `Anthropic\Vertex\Client`, created through `::fromEnvironment()`. Claude Models on Google Cloud (Anthropic managed) is reached with `Anthropic\GoogleCloud\Client`, which is in beta and requires the `google/auth` package as a soft dependency. The namespace alone can mislead: the class with "GoogleCloud" in its name is for the offering that Anthropic manages, while Google's managed offering sits under `Vertex`.